**Decision guide: can the Usage and Cost Analytics API profile this Claude workload?**

A cost profile of a Claude application is either measured through the Usage and Cost Analytics API or estimated from code. Measured numbers are the better basis when access exists. Whichever method is used, the workload's own shape decides which savings are worth pursuing. The account and platform determine how far measurement goes.

**Individual account.** No credential exists for this API, so estimate from the code.

**Organization with a credential.** Measure. The credential type depends on the organization type and platform, and the reads spend no tokens because no model is called.

**Claude Platform on AWS.** Measure region by region. A single request returns the workspaces of one region only. List every region that the code uses, query each one, and add the results.

**Claude Enterprise.** Measure with fewer slices. Splits by API key, workspace and service tier are unavailable, which rules out per-key, per-workspace and batch-share reads. If the plan is seat-based, the usage endpoint and the cost endpoint each reflect usage credits and nothing beyond them.

**Amazon Bedrock, Vertex AI or Microsoft Foundry.** Do not assume coverage, because the Usage and Cost Analytics page does not list traffic from these platforms. First ask whether the traffic appears in an organization whose usage reports someone on the team holds a credential for. If it does not, build the profile from the `usage` objects that the application logs, or from the billing view of the platform itself.